**How do I find out which Claude models my organization is actually able to call?**

Ask the Claude API directly:

```
GET /v1/models
```

This call shows the models your organization can use. It is especially helpful when a request fails with 404 `not_found_error` on a model ID, because that error looks identical whether the model doesn't exist or exists but is unavailable to your organization. Compare the ID you sent with the results, and watch for small typos such as `claude-sonnet-4.6` in place of `claude-sonnet-4-6`.